The testdino-manual-tests skill of the TestDino plugin gives Claude two instructions about the contents and placement of a new manual QA test case. The target suite is to be confirmed or resolved first. Steps, preconditions, and postconditions are then to be included in the case when the user provides them. The tool for creating a case is `create_manual_test_case`.